A municipal library's developer, Oren, runs a Model Context Protocol (MCP) server for the catalog. Colleagues keep asking what it actually offers, and he has tried cramming an explanation into its display label.

The `Implementation` interface in MCP 2026-07-28, which describes an MCP implementation, has a better home for that text. Its optional `description` string is a human-readable account of what the implementation does. Clients and servers alike can use it to give context about their purpose and capabilities. A server might describe the types of resources or tools it provides, while a client might describe its intended use case. Oren shortens `title` again and moves the explanation:

```json
{
  "name": "library-catalog",
  "title": "Library Catalog",
  "version": "1.0.0",
  "description": "Provides tools for searching books and resources listing branch opening hours."
}
```